An invoice-processing service builds every Claude API call from one shared dictionary of settings: a forced tool, an output format, stop strings and context management. The developer added a summarization step using that dictionary, and the API refused it.

The step uses on-demand compaction (beta, header `compact-2026-09-04`), requested with `"compaction": {"type": "summarize"}`. Four settings have to stay off that request:

- `context_management`, which can't share a request with on-demand compaction
- `stop_sequences`
- `output_config.format`
- `tool_choice` when its type is `any` or `tool`

The last three are output controls. They would have no effect on a call that only summarizes, and the API rejects them. The service should strip these four from its shared settings for the compaction call, while leaving the system prompt and tool definitions the same as in the rest of the conversation.